A nonprofit's treasurer must tell the board how the organisation's cash moved from the start of the period to the end. She also wants to know whether the rows and totals she sees in Claude have passed through a formatting script.

The Arfiti plugin for Claude covers both points with one command:

```
/cash-flow
```

It presents the server's cash flow statement from the Arfiti finance system, including its opening-to-closing cash bridge and its reconciliation verdict. The bridge gives her the path from starting cash to ending cash. On her second question, the plugin's listing says: "No formatter; the server's rows and totals are shown as returned." This sets `/cash-flow` apart from `/balance-sheet`, which uses format_balance_sheet.py, and from the aging commands, which use format_aging.py.